**Claude GitHub App and Claude Tag**

The Claude GitHub App is how Claude Tag gets access to GitHub repositories. An admin uses it rather than creating a custom connector with a credential type such as **Bearer** or **MCP Connector**. Through the app, Claude can work with branches, pull requests, review, and CI follow-up on GitHub. Custom connector credential types, chosen in the **Add a connector** dialog, are for other services with an API that the preset list doesn't include.